Silence about vault credentials does not prove that every refresh succeeded. A Claude Managed Agents webhook endpoint is sent only the kinds of events it signed up for, so a missing alert can mean that the endpoint never asked for them. Check the endpoint's event types: unless the `data.type` value `vault_credential.refresh_failed` is among its subscriptions, Anthropic does not deliver those events to it.